A first-year associate has been handed a numbered set of produced documents and told to work out what they show, in date order. The `/chronology` skill in Anthropic's claude-for-legal repository has a `--documents` mode, the default for firm associates and paralegals, that concentrates on productions.

Beyond the configuration and any uploaded files, this mode has Claude read two further inputs, each under a condition. The first is metadata from an eDiscovery platform, organized by custodian and date range, which applies only if a connector is available. The platforms named are Everlaw, Relativity, DISCO and Aurora. The second is a Bates-range manifest or production index, which Claude reads only if the associate points at one. To have her index used, she needs to identify it for Claude.